The secrets hygiene step of `modernize-status` (Code Modernization plugin) asks whether `analysis/.gitignore` exists and covers `SECRETS.local.md` and `*.local.patch`, using `git check-ignore` in a git repository. If `SECRETS.local.md` exists, two more checks follow. It must not be tracked, so `git ls-files --error-unmatch` should fail. It must never have been committed, so this should print nothing:

```
git log --all --oneline -- <path>
```

Should either of those two checks fail, the command tells Claude to say so prominently and to recommend rotation and history scrubbing.